`_template/PREFLIGHT.md`, the checklist completed before each pull request to anthropics/claude-code-playground, requires that an entry run from a clean checkout. Someone following the entry's README should be able to run it with placeholder configuration only. Environment variables that the entry requires are documented in a `.env.example` file, and never in a real `.env` file.